**What are the standard ways to use real traffic in an eval when the raw text can't be committed to git?**

For a Claude app whose production logs contain PII or fall under a retention policy, there are three routes.

One is to store only identifiers in the repo and have the runner, the script that executes the eval, fetch the real inputs at eval time. Nothing sensitive ever lands on disk.

Another is for the data's owner to pull a sample and anonymize it themselves.

The third is to rewrite each real input into a synthetic one that preserves its shape and difficulty while replacing the identifying content. If someone else, or a coding assistant, does the rewriting, the owner should see the rewrites before they are used as eval cases.